A newly hired head of legal at a logistics company finds that contracts live in one folder, requests arrive in three inboxes, and nobody can say which lawyer last dealt with a given supplier. She wants one place that ties all of it together.

Sandstone is aimed at this kind of department. It describes itself as "the home for AI-native legal departments, built by legal experts and GCs," where GCs means general counsels. According to Sandstone, it connects every request, document, company and person tied to legal work into one system. Those four things cover what she has lost track of: the requests, the contracts, the supplier and the lawyer.

Sandstone also has a connector listed on the Claude marketplace at https://claude.com/marketplace/plugins/sandstone, which brings that connected context into conversations with Claude.